The lite builder, `build-report-lite.mjs`, turns a Claude app eval into one static file called `report.html`. That page holds a summary for each variant (each version of the app under test), a sortable per-case table, and a link to every trace file. The table shows the primary metric per variant, the split, the tags and the prompt. Transcripts are not inlined and there are no charts. Unlike the full viewer, this builder is always extracted with the Claude API skill.